**Telling Claude Desktop which login server to use**

Hana administers identity for a retailer and has already registered an OAuth client for an internal MCP server. She wants the configuration to state exactly which authorization server issues the tokens. In a Claude Desktop MDM or bootstrap configuration, the server's `managedMcpServers` entry names it alongside `oauth.clientId`, using one of three options:

- `oauth.tenantId` plus `oauth.scope`, for Microsoft Entra ID
- a single `oauth.authorizationServer` entry
- `oauth.authorizationUrl` plus `oauth.tokenUrl`

She picks just one. Her provider isn't Entra ID and has one address, so a single `oauth.authorizationServer` entry suits her. A colleague with Entra ID would give the tenant ID and scope instead.

Listing several `oauth.authorizationServer` entries works differently: the server that Claude Desktop discovers must then match one of the listed entries.